**Claude Sonnet 5: strengths and prompt compatibility**

Claude Sonnet 5 is an Anthropic model on Claude Platform whose particular strengths are coding and agentic tasks. It performs well out of the box on prompts that were written for Claude Sonnet 4.6, so a developer who migrates can begin with the prompts already in use. Tuning effort then goes to the behaviors that most often need it, such as response length, the effort setting and the default for adaptive thinking.